Priya builds a support dashboard with the TypeScript Agent SDK and wants to show a checklist of what Claude is working through. Until now she has been scraping bullet points out of chat text. The `TodoWrite` tool gives her structured data, because it creates and manages a task list for tracking progress. Its input looks like this:

```typescript
type TodoWriteInput = {
  todos: Array<{
    content: string;
    status: "pending" | "in_progress" | "completed";
    activeForm: string;
  }>;
};
```

Every item carries two strings, `content` and `activeForm`, plus one of three statuses.

In Claude Code v2.1.268 and later (bundled from SDK v0.3.268), task-tracking tools are on by default only for Claude Opus 4.7, Claude Sonnet 4.6, Claude Haiku 4.5 and earlier models, and other models need an opt-in. Priya must also set `CLAUDE_CODE_ENABLE_TASKS=0` to get `TodoWrite` instead of the four Task tools.